**Helping headless runs recover from a flagged `rm`**

Headless Claude Code runs, those started with `-p`, were given more to work with when an `rm` command was flagged. As of September 18, 2026, version 2.1.277 identified the offending command and proposed a `${VAR:?}` guard, with recovery as the stated aim. Both details appeared in the dangerous-rm permission prompt.